`server/discover` lets a client learn a server's supported protocol versions up front in Model Context Protocol (MCP) revision `2026-07-28`. Servers MUST implement it, while clients MAY call it before sending any other request and are not obliged to. A client that skips it is free to invoke any RPC inline and handle `UnsupportedProtocolVersionError`, the error that lists the server's supported versions, if its preferred version is refused.